Lena is defining a typed struct so her backend can save the response after it creates a credential store for her company's Claude agents. She needs the complete list of fields so nothing gets dropped during parsing.

In the Claude API's Managed Agents beta, `POST /v1/vaults` returns a `BetaManagedAgentsVault` object, a vault that stores credentials for agents to use during sessions. It has seven fields: `type`, which is always `"vault"`, then `id`, `archived_at`, `created_at`, `display_name`, `metadata` and `updated_at`. Lena should make `archived_at` nullable and model `metadata` as a map of strings. A sample response:

```json
{
  "id": "vlt_011CZkZDLs7fYzm1hXNPeRjv",
  "archived_at": null,
  "created_at": "2026-03-15T10:00:00Z",
  "display_name": "Example vault",
  "metadata": {
    "environment": "production"
  },
  "type": "vault",
  "updated_at": "2026-03-15T10:00:00Z"
}
```